**`ant` flags for files on a self-hosted server?**

*Using the `ant` CLI with self-hosted Claude Managed Agents. What do I pass so file requests work? Same for session commands?*

Give the files beta with the `--beta` option:

```bash
--beta self-hosted-files-2026-12-09
```

Session commands need the Managed Agents beta as well:

```bash
--beta managed-agents-2026-04-01
```

This differs from the SDK, where session calls add the Managed Agents beta for you. With `ant` you pass it yourself. Leaving out the files beta earns a `400` error on any request that uploads, lists, reads, downloads or uses a file. Drop `self-hosted-files-2026-12-09` when `ant` talks to the hosted service, which refuses it. The Files API is in preview on a self-hosted server.